Rosa, a logistics analyst, has worked in one long conversation all week. This morning every message in it fails, yet a fresh conversation answers normally. Her company runs Claude Desktop on third-party (3P), with requests routed through its own LLM gateway, and the help desk wants the exact error wording.

The error text helps identify this case. In Claude Desktop 18.19841.1 or later, when every message in one conversation fails but new conversations work, the error can end with `If other sessions work and this one keeps failing, start a new session.` If Rosa is working in Code, she selects **View details** on the error card to read the error's text, and she can pass that to the help desk. The gateway administrator then checks the gateway's logs for the provider's response to one of the failed requests.